**Q: My Zoom Video SDK wrapper already hands me Bitmap frames that display fine in WinForms. I can assign those same objects to a WPF Image control, can't I?**

No, the two frameworks use different frame types in the Zoom plugin's UI Integration Guide for Zoom Video SDK Windows (from Anthropic's knowledge-work-plugins repository). In WinForms the video frame is a `System.Drawing.Bitmap`, and it is shown through `PictureBox.Image`. In WPF the frame is a `System.Windows.Media.Imaging.BitmapSource`, and it is shown through `Image.Source`.

Because the shared C++/CLI wrapper around the native SDK delivers a `Bitmap`, a WPF app needs an extra Bitmap → BitmapSource conversion step before display. The guide lists the extra step for WinForms as "None". For WPF it places the conversion in the C# interop layer, `ZoomSDKInterop`.